Thread sharing by link is a beta feature in Claude, listed in the Claude changelog among new features and improvements. It lets a user take a thread from a personal project and share it through a link. The changelog states that signed-in viewers can read the thread that has been shared this way.